**I'm about to bulk-rewrite every `output_format`. Any reason not to?**

*One find-and-replace across the repo would finish this part of our `anthropic` Python SDK 0.x to 1.x move.*

Hold off, because the same name covers two different uses and only one is affected. Look at the value on each line:

```python
output_format=Model    # helper argument: unchanged in 1.x
output_format={...}    # raw dict: affected by the upgrade
```

The `output_format=Model` helper argument works in 1.x as it did before, so a blanket replacement would alter code that is already correct. The raw `output_format={...}` dicts are the uses that the upgrade affects. Search for `output_format`, sort the hits into those two groups, and edit only the raw dicts in SDK calls.